**What's new in Claude Opus 5.6 and the Claude Opus 5.6 migration guide**

"What's new in Claude Opus 5.6" is the Claude Platform documentation page that lists the changes from Claude Opus 5.5, so Claude Opus 5.5 is the baseline for its comparison. It is at https://platform.claude.com/docs/en/models/opus-5-6/whats-new-opus-5-6.

The "Claude Opus 5.6 migration guide" is a separate page from Anthropic, and it covers what to change in your code. Its address is https://platform.claude.com/docs/en/models/opus-5-6/migration-guide.